**Review comments on a batch polling loop that never exits**

The change under review is meant to wait on a batch from the Message Batches API, which processes Messages requests asynchronously on the Claude API. It uses the Python SDK:

```python
while True:
    message_batch = client.messages.batches.retrieve("my-first-request")
    if message_batch.processing_status == "succeeded":
        break
```

**Wrong exit value.** `succeeded` is a result type for an individual request. The batch-level field `processing_status` describes the processing stage. It begins at `in_progress` and moves to `ended` after every request has finished and results are ready. Compare against `"ended"`.

**Wrong identifier.** `my-first-request` is a `custom_id`, the label for one request inside a batch. Polling needs the `id` of the batch itself, which looks like `msgbatch_01HkcTjaV5uDC8jWR4ZsDV8d`. Take it from the response to the create call. Listing batches also provides it. The list endpoint covers all Message Batches in the Workspace and paginates its results, and the SDK requests further pages on its own:

```python
for message_batch in client.messages.batches.list(limit=20):
    print(message_batch)
```

**No pause between calls.** The loop should check periodically, so add a wait such as `time.sleep(60)` after each check that finds the batch unfinished.

Suggested replacement:

```python
import time
import anthropic

client = anthropic.Anthropic()
MESSAGE_BATCH_ID = "msgbatch_01HkcTjaV5uDC8jWR4ZsDV8d"

while True:
    message_batch = client.messages.batches.retrieve(MESSAGE_BATCH_ID)
    if message_batch.processing_status == "ended":
        break
    print(f"Batch {MESSAGE_BATCH_ID} is still processing...")
    time.sleep(60)
print(message_batch)
```